# Administrator Briefing: Claude Code 2.1.296 and 2.1.299

This briefing collects the October 2026 changes that concern people who manage Claude Code for an organization.

## Claude apps gateway policies
Claude Code 2.1.296 (October 9, 2026) added a `code` key to the Claude apps gateway's `managed.policies[]`. The key accepts the same settings as `cli` and applies them in Claude Desktop's Code tab as well. Placing `code` beside `desktop` has a further effect: it turns on Claude Desktop's gateway mode.

## Managed rules and mods
Mods are add-ons that hook into Claude Code, and users can install their own. Version 2.1.299 (October 14, 2026) improved how three things are enforced against user-installed mods: managed permission rules, managed hooks and organization MCP tool names.

## Self-hosted environments
For cloud sessions, the 2.1.296 release added a status filter in admin settings. It sits on the Sessions and Runners lists of a self-hosted environment's Activity tab, and more than one status can be selected at the same time.

## Claude Tag
Also in the 2.1.296 release, Claude Tag gained memory management on the Activity page's Memory tab. Members who hold the Claude Tag Admin permission could now create, edit and delete workspace and channel memory files there.

A visible change came to Claude in Slack too. The footer that carries the session link, model and cost began appearing only on Claude's newest reply in a thread, and the reply before it drops the footer. Anyone looking for a session link should check the latest reply.